**Rolling out auto mode configuration to a whole organization**

A company that wants Claude Code's auto mode classifier to trust the same source-control org and team cloud buckets for all its developers can distribute the `autoMode` settings block organization-wide. Without entries in `autoMode.environment`, the classifier trusts only the working directory and the current repo's configured remotes. The mechanism for deploying that configuration across the organization is managed settings.